A security analyst, Kwame, adds a host pattern to stop developers from using one plugin marketplace. Claude Code shows a warning about the entry, and the pattern blocks nothing.

He is editing `blockedMarketplaces` in Claude Code's managed settings, the policy his company pushes to all machines. Claude Code v2.1.277 or later handles mistakes here in three ways:

- An invalid individual entry is stripped, and the valid subset is enforced.
- An entry that parses but can never match, such as a `hostPattern` regex that doesn't compile, is kept with a warning. It blocks nothing until fixed, but marketplace restrictions stay active.
- A wholly invalid value is dropped with a warning, since blocking every marketplace would block sources the policy never named.

Earlier versions drop the whole key when its value or any entry is invalid. Kwame's case is the second one, so he must repair the regex for the block to work.